**Max plan API credit: $100 monthly, correct?**

Correct. The Claude Max plan gets $100 in credit a month for the Claude Platform, as Anthropic announced in the Claude changelog on October 7, 2026. The credit is meant for running your own apps and agents, and you can use it without adding a payment method. To claim it, a Max subscriber links a Claude Console organization in Settings > Billing. For comparison, the Ultra plan gets $200 a month, and the Team plan's credit is calculated per seat.